**Q: Total beginner. What information goes into a first request to Claude? I'm expecting a long list of settings.**

The list is short. Every SDK example in the Claude API quickstart passes three things: a model, a max-tokens value of 1000, and a messages list holding one user message. With the Anthropic Python SDK it looks like this:

```python
import anthropic

client = anthropic.Anthropic()

message = client.messages.create(
    model="claude-opus-5-6",
    max_tokens=1000,
    messages=[
        {"role": "user", "content": "Suggest three names for a hiking club."}
    ],
)
```

If you move to another language, watch the name of the token field. Python and TypeScript both call it `max_tokens`, while C# and Go call it `MaxTokens`. The value in the quickstart is 1000 in all four.